A radio station's script creates one research assistant per show and labels each with the show's full promotional blurb. Some blurbs run to 400 characters, and new shows have none yet.

Claude Managed Agents stores an assistant as an agent, a persisted and versioned configuration made with `agents.create()`. That call has two required fields. `name` is a human-readable string of 1 to 256 characters, so neither an empty blurb nor a 400-character one fits. `model` is a Claude model ID, given as a bare string or as an object taking `id`, `speed`, `effort` and `inference_geo`.

The show's short title works as the name, and the blurb fits the optional `description` field (up to 2048 characters). In TypeScript, the required part is:

```ts
const agent = await client.beta.agents.create({
  name: "Morning Show Researcher",
  model: "claude-opus-5-6",
});
```